A warehouse operations manager, Tomás, has half a day set aside for professional development. His director wants him to pick something on working with AI that fits the time and leaves him with something to show for it.

"AI Fluency: Framework and foundations" on Claude Academy matches both needs. The course, which teaches human-AI collaboration through Delegation, Description, Discernment, and Diligence, is listed at 4 hours with 1 quiz. After a learner finishes the course, they have the opportunity to take a final assessment and earn a completion badge. For Tomás the order is to work through the 4 hours of material first, then take the final assessment to earn the badge that he can show his director.